`ANTHROPIC_DEFAULT_HAIKU_MODEL` lets Claude Code evaluate a `/goal` condition on a different model. Its reach is wider than goals, because Claude Code reads it in every place where it uses the small fast model, the model that judges a goal after each turn. Once it is set, the `haiku` alias resolves to the chosen model as well, and session title generation and some other background tasks run on that model too.